**Since `web_search` in Claude Managed Agents accepts things like `example.com/blog`, shouldn't I always use the most specific path for tighter control?**

A longer entry isn't a stricter one here. The API does accept a path suffix on a `web_search` domain in `allowed_domains` or `blocked_domains`, but the search provider matches that suffix as a URL pattern rather than as a strict host rule. Plain hostnames are the preferred form for this reason.

When the content you want lives on its own subdomain, name that host instead, as in this Python config entry:

```python
{"name": "web_search", "allowed_domains": ["docs.example.com"]}
```

That entry matches `docs.example.com` and its subdomains without opening up `example.com`. Hostnames also work for both web tools, whereas `web_fetch` rejects any domain that has a path.